# Reference card: input tokens added by tool declarations

Declaring one of Anthropic's tools in a Claude API request adds input tokens. The amount depends on the tool version and often on the model. Look up the exact identifier that your request uses.

| Tool version | Condition | Added tokens |
| --- | --- | --- |
| `text_editor_20250728` | Claude 4.7 and later, Claude Mythos Preview | 974 |
| `text_editor_20250728` | Claude 4.6 and earlier | 745 |
| `browser_toolset_20260801` | Default members, Claude Sonnet 5 | about 6,670 |
| `browser_toolset_20260801` | Default members, other supported models | about 6,610 |
| `computer_20251124`, `computer_20250124` | System prompt overhead | 466–499 |
| `computer_20251124`, `computer_20250124` | Each tool definition | about 735 |

**Text editor.** Beyond the listed overhead, the tool is billed like other tools, at the normal input and output token prices of whichever model handles the request.

**Browser use.** The toolset, which groups several member tools, is priced under standard tool use pricing. Its roughly 6,600 tokens include both the member definitions and the tool use system prompt. Add about 880 tokens if all four optional members are enabled. Members disabled with `configs` bring the count down.

**Earlier computer use versions.** The 735 figure was measured with `computer_20250124`. The two rows for these versions must not be used for `computer_toolset_20260801`, which has its own overhead.

**Combinations.** Neither computer use nor browser use absorbs the cost of neighboring tools. Bash and the text editor have separate token costs when paired with computer use. With browser use, the same is true of computer use, bash, the text editor and your own tools.